Six sticky notes cover the monitor of a developer who is winding down a furniture-assembly helper, and she can't decide which cleanup task comes first. Her Claude workspaces store Sealed Safety Data in the company's own Google Cloud bucket, through customer-owned storage in Enterprise Frontier Safeguards (EFS, in beta). The order is fixed, and jumping ahead can lose data:

1. Respond to each workspace's open Safety Cases, then wait until they close.
2. Take every workspace off the bucket.
3. Send test requests with no sensitive data from each workspace until no new objects arrive.
4. Stop any pipeline that applies the Terraform setup file, since an apply recreates Anthropic's grants.
5. Talk to the Anthropic account team and wait for confirmation that Anthropic has stopped using the bucket.
6. Remove Anthropic's grants and nothing else.